**`ant messages create` and automatic base64**

`ant messages create` calls the Messages API from the `ant` CLI, and its `--message` value can point to a local PDF with a quoted `@` path. The CLI detects the file type and base64-encodes binary files, so you skip that step.

```bash
ant messages create \
  --model claude-opus-5-6 \
  --max-tokens 1024 \
  --message '{role: user, content: [
    {type: document, source: {type: base64, media_type: application/pdf, data: "@./scan.pdf"}},
    {type: text, text: "Extract the text from this scanned document."}
  ]}'
```

Two prefixes override detection: `@file://` for plain text and `@data://` for base64.